**Q: I'd love to get my team talking about how we use AI, but I have no idea how to open without it getting awkward. Any concrete starters?**

Claude Academy's tutorial "Building AI-fluent organizations" offers three, one for each lever in its framework:

- **Mindsets** (beliefs about AI): show the tutorial's seven mindsets at a team meeting and discuss which are most important to your work.
- **Skills** (ability to complete complex tasks with AI): ask people for the hardest task they can complete with AI, and how they do it.
- **Access** (what people can use): check what information your AI tools can reach.

Before choosing, take a few private minutes to reflect with one team in mind, then use what you notice to pick one starter.